`setup init` has five flags and `setup renew-cert` has three. Both are subcommands of the setup component for MCP tunnels on Claude Platform (research preview).

| Flag | `setup init` | `setup renew-cert` |
| --- | --- | --- |
| `--api-url` | Yes | No |
| `--tunnel-id` | Yes | No |
| `--output` | Yes | Yes |
| `--cert-duration` | Yes | Yes |
| `--token-version` | Yes | No |
| `--renew-before` | No | Yes |

The overlap between them is limited to the output destination and the certificate validity period.